The coach plugin is an add-on that PwC built for Claude Code to pace 400 people through a training session of about an hour. As PwC partner Ussama Baggili described it to Anthropic, the plugin tells trainees what the training will take them through and helps set its structure. It walks them through the steps to their first prompt, and it coaches them to work with Claude by starting with the outcome in mind and working backwards from there.